**SharePoint write tools added in Claude Desktop 19.9903.0**

Claude Desktop 19.9903.0 added four write tools to the local Microsoft 365 connector, under Microsoft Graph scopes that the connector's `managedMcpServers` entry may already list:

- `Files.ReadWrite.All`: `sharepoint_create_sharing_link`
- `Sites.ReadWrite.All`: `sharepoint_create_list_item`, `sharepoint_update_list_item`, `sharepoint_delete_list_item`

The tools appear when a device updates. If the entry's `toolPolicy`, which sets approvals per tool, has `"*"` set to `"allow"`, Claude calls them in the Claude tab without asking the user. Set any tool you want off to `"blocked"` before devices update.